**What happens if I send `/theme` as a prompt through the Claude Agent SDK?**

You get back `/theme isn't available in this environment.` as the result, and no model turn is spent. `/theme` is a real built-in Claude Code command, but it needs an interactive terminal, so it isn't available in an SDK session and doesn't appear in the `slash_commands` field of the `system/init` message. Any `/<name>` that matches a built-in command unavailable in the session is handled this way. A name that matches no command at all is treated differently: from Claude Code v2.1.274 on, it goes to Claude as an ordinary message and uses a model turn.